**MCP client or MCP server: usually one of the two**

The MCP client and the MCP server are the two sides of a Model Context Protocol (MCP) connection: the server provides functionality such as tools, and the client lets an application use it. Most real-world projects implement only one side. The Claude Academy course "Building with the Claude API" has learners build both, but it does so purely to show how the two sides work together.